An operations analyst wants to know how much his colleagues use Claude and has been polling them by email. At his previous employer, which was on Claude Enterprise, he could see the figures directly as an Admin. His new company is on Claude Team, he is an Admin again, and the figures are unavailable to him. Usage analytics is the feature he needs, and access depends on the plan. On Claude Enterprise plans, Admins, Owners and the Primary Owner can view usage analytics. On Claude Team plans, only Owners and the Primary Owner can. Users cannot view usage analytics on either plan. On Team, he can ask an Owner or the Primary Owner to look up the numbers or to change his role to Owner.